**Accuracy and counting limits of Claude vision**

Claude vision, available on all Claude models such as Claude Opus 5.6, has known limits in accuracy and counting. Claude might hallucinate or make mistakes on three kinds of input: low-quality images, rotated images, and very small images under 200 pixels. Object counts are approximate and might not always be precisely accurate. Counting is especially unreliable when an image holds a large number of small objects, so such a total should be treated as an estimate.